Omar keeps Code tab sessions of the Claude Desktop app open in their own windows and wants a hint of blue along the top to match his palette. His Claude Code colors mod already builds `theme` with `makeColors` in `register.js`. Right after that call, he adds a color named `bg-title-bar` for each mode:

```javascript
Object.assign(theme.inputs.light, { 'bg-title-bar': '#1d5fd1' })
Object.assign(theme.inputs.dark, { 'bg-title-bar': '#7fb0ff' })
```

Both values are six-digit hex colors. Omar starts a new local session and opens it in its own window. The title bar turns a faint blue, not the full shade he typed, because the app uses only a little of the color.

This works in Claude Desktop v19.28495.1 or later. With a third-party provider, it requires v19.56994.1 or later.